**Worked example: a campaign with time but little spend**

A hypothetical team selling scheduling software applies the campaign-plan skill from Anthropic's marketing plugin.

The skill calls for a brief audience profile, not a full persona, in this form: "[Role] at [company type] who is struggling with [pain point] and looking for [desired outcome]. They typically discover solutions through [channels] and care most about [priorities]." The team writes: "Operations manager at a mid-size retailer who is struggling with shift gaps and looking for predictable staffing. They typically discover solutions through peer communities and review sites and care most about quick setup."

Messaging follows the skill's four-question hierarchy. "Why should I care?" addresses the pain point or opportunity, here shift gaps. "What is the solution?" positions the software. "Why you?" differentiates it from alternatives. "What should I do?" is the call to action, such as booking a demo.

Channels, under the skill, follow the audience's location and not the marketer's comfort. The team checks where the audience spends time, the buying stage targeted, the content it has or can produce, past results where data exists, and budget. Paid channels require spend, while owned and earned channels require time, so the team looks at earned options and their typical metrics:

| Earned channel | Typical metrics |
|---|---|
| PR/media | Coverage, share of voice, referral traffic |
| Guest content | Referral traffic, backlinks |
| Influencer/partner | Reach, engagement, referral conversions |
| Community | Mentions, engagement, referral traffic |
| Reviews/ratings | Review volume, rating, conversion lift |

Because its profile names peer communities and review sites, the team picks community and reviews/ratings.